IDC Quanta, the connector that links Claude to IDC's research library, ties its numbers to their origins. Its Claude marketplace listing states that every figure is linked to the original IDC document. The listing gives the reason in its own words: "so the analyst behind the number is never lost". This applies to the sourced answers, vendor scorecards and competitive briefs that a user gets back through the connector.